**I'm new to this. I created a message thread and got a reply. How do I send turn two, and do I resend everything like I normally do?**

Send only what is new. On a message thread (a beta of the Claude Messages API that keeps the conversation on the server), the follow-up is a continue request. It points at the previous response's `id` and leaves out `system` and `tools`. In Python:

```python
reply = client.beta.messages.create(
    model="claude-opus-5-6", max_tokens=16000, cache_control={"type": "ephemeral"},
    messages=new_messages,
    thread={"type": "continue", "previous_message_id": previous_id},
    betas=["message-threads-2026-08-12"],
)
```

`new_messages` contains the messages since the last response, and `previous_id` is that response's `id`. Sending `system` or `tools` here returns a 400, even if the value is `null`. Always continue from the latest `id`, since each one can be continued once.